Parallel tool calls that mix web search with a client tool, meaning one your application runs, put the search on hold in the Claude Messages API. When both calls belong to the same group, the API does not run the search yet and ends the response with this stop reason, not `pause_turn`:

```json
{"stop_reason": "tool_use"}
```

Your application then returns the results of its client tools. The API carries out the pending web search in that next request.